A weather-aware gardening scheduler makes Claude Opus 4.5 call its forecast tool on every request, leaving the model no choice. That worked until the developer added a reasoning allowance, and now the same requests fail. The developer also hoped to see Claude reflect after the forecast arrives and before it calls the calendar tool.

The allowance is extended thinking (`thinking.type: "enabled"` with `budget_tokens`), a deprecated setting with two rules for tool use. First, forced tool calls return an error while it is on, so a single request can force the tool or carry a budget, but not both. Second, thinking between tool calls needs a beta; setting a budget alone doesn't provide it.

The developer can drop the forcing, or drop the budget on requests that must force the forecast tool. Anthropic's extended thinking reference covers both rules.